The High-Volume Meeting Platform pattern in the partner-built Zoom plugin for Claude sets two rules about queues and writes. Rule three reads "Queue everything that touches Zoom when you need backpressure control," where backpressure control means limiting how fast work flows to a downstream service. Rule four reads "Verify webhook signatures before durable write," so the signature check comes ahead of the write to the durable queue.